Log retention and session content are the developer's responsibility in a self-hosted Claude Managed Agents environment (beta). Conversation content and tool outputs pass through your worker, the process that serves sessions, and they stay in your environment. You retain, redact, or delete that data in line with your own policies. Anthropic has no visibility into what the worker does with session content after delivery.